With only `{"type": "self"}` in its roster, a Claude Managed Agents (beta) coordinator delegates everything to copies running its own model, even plain reading. The next step keeps that entry and adds a less expensive option next to it. A second agent is defined on a smaller model of the current generation, and the choice turns on judgment: Claude Haiku 5.5 in general, Claude Sonnet 5.6 where the delegated work demands more of it. That second agent is the worker, referenced in the roster alongside `self`.